The workspace administrator at an architecture firm came back from leave in early June 2026 and heard that staff could get free usage for trying Claude Code or Claude Cowork. She went looking for a sign-up form or a setting to switch on, worried that the firm had missed a step while she was away.

There was nothing for her to turn on. Organizations were enrolled automatically in the Claude Enterprise per-seat activation credits promotion, which was set to run from June 2 to July 2, 2026, and no admin setup was required. The promotion covered usage-based Claude Enterprise plans and gave each eligible new user $1,000 in usage credits. The action that issued the credits belonged to the individual user: sending a first Claude Code or Claude Cowork message, having used neither product on a Claude Enterprise plan before.